**What does my backend for `memory_20250818` have to support to be complete?**

Six commands: `view`, `create`, `str_replace`, `insert`, `delete` and `rename`. The Claude API's memory tool is client-side, so your handler receives the tool input, reads its `command` field, routes to the matching operation and returns a string as the result. This excerpt from the Claude Cookbook's Python handler shows the shape for two of the commands:

```python
def handle(self, tool_input: dict) -> str:
    cmd = tool_input.get("command")
    if cmd == "create":
        return self._create(tool_input["path"], tool_input["file_text"])
    if cmd == "delete":
        return self._delete(tool_input["path"])
```

The remaining four commands get branches of the same kind, each calling a method that returns a string.